**Before and after: turning a public OAuth client into a confidential one in a Claude Managed Agents vault**

An `mcp_oauth` credential in a vault, the Managed Agents credential store, lets an agent authenticate to an MCP server. Its `auth` object holds `type: "mcp_oauth"`, `mcp_server_url`, `access_token`, `expires_at` and an optional `refresh` block. For Notion with a public client, the block reads:

```json
"refresh": {
  "refresh_token": "<refresh token>",
  "client_id": "<your OAuth client_id>",
  "token_endpoint": "https://api.notion.com/v1/oauth/token",
  "token_endpoint_auth": { "type": "none" }
}
```

The type `"none"` suits a public client because such a client has no secret to present. A confidential client does have one, so `token_endpoint_auth` must take one of the two other shapes, both of which include `client_secret`.

When the token endpoint wants HTTP Basic auth:

```json
"token_endpoint_auth": { "type": "client_secret_basic", "client_secret": "..." }
```

When it wants the secret in the request body:

```json
"token_endpoint_auth": { "type": "client_secret_post", "client_secret": "..." }
```

These three values are the complete set for `type`. The `client_secret`, like `access_token` and `refresh_token`, is write-only and is never returned in API responses.

Changing the client type leaves the division of labor as it was. You obtain the initial access and refresh tokens yourself, and the procedure depends on the MCP server, so check that server's documentation. After the tokens are stored in the vault, Anthropic performs renewals against `refresh.token_endpoint`.